Wedding planners using a seating-chart tool fire off corrections in quick bursts, and the developer has built a local holding buffer that releases one message only after the previous task ends.

Much of that buffer is unnecessary with Claude Managed Agents. A session accepts events while it is `running` or `idle`, and messages are queued and processed in order. Two situations are exceptions. A session waiting on the client (`stop_reason: requires_action`) or paused at its budget (`budget_reached`) accepts only settle events, which resolve work already in progress: `user.tool_confirmation`, `user.tool_result`, `user.custom_tool_result` and `user.interrupt`. The tool should hold back new corrections in those two cases. One refinement applies to async tools: with them, a session waiting on the client usually accepts a `user.message` too.